# Field notes: what went missing after a coding agent moved to Claude Fable 5.2

These notes follow a tool-using agent on the Messages API after its switch from Claude Opus 5. In each case, some text or reasoning disappeared.

**The progress panel went blank.** The panel displayed `text` blocks, which is how Claude Opus 5 returns what it writes between tool calls. Claude Fable 5.2 puts that narration in progress-update `thinking` blocks, at most one ahead of each tool call. Setting `thinking.display` to `"updates"` (in beta) delivers the updates as text and keeps reasoning hidden, while `"summarized"` delivers both. The panel now renders `thinking` blocks that are non-empty.

**A cleanup step was discarding blocks.** The code that skipped empty blocks for display also removed them from the next request. Display and history need separate handling: Claude Fable 5.2's `thinking` blocks go back unmodified on every turn, empty ones too. During a tool-use loop they travel in the same request as the tool results.

**Rerouted sessions lost their reasoning.** A router sent some conversations back to Claude Opus 5 midway. Claude Opus 5 can't read Claude Fable 5.2's thinking blocks, so the API removes them before the model receives them. The request succeeds and the removed blocks aren't billed, but turns after the handoff proceed without that reasoning. The opposite direction is safe, because Claude Fable 5.2 reads Claude Opus 5's blocks.

**Replays in a second account differed.** Saved sessions were being rerun under an unrelated test account. The API drops Claude Fable 5.2 thinking blocks produced by another account. Replays now use the originating account, and an account linked to it would work as well.